# 401 errors that came back later in a session on older Claude Code

A session that failed with 401 errors again once a short-lived token ran out matches a behavior of Claude Code releases earlier than v2.1.225. Partway through a session, those releases could swap the long-lived token supplied through the environment for a stored login's short-lived access token, and the failures returned when that access token expired. Later versions make no such swap. The variable whose value was overwritten is `CLAUDE_CODE_OAUTH_TOKEN`.